Students on a statistics course paste in a dataset, and the agent's first move is nearly always to run code on it. That first run feels slower than later ones. The course's self-hosted Claude Managed Agents server inherited a settings file in which `scheduler.sandbox_claim` is `tool_call`.

This setting (`CMA_SCHEDULER__SANDBOX_CLAIM`) decides when a worker can start a session's sandbox. With `tool_call`, that happens at the session's first tool call that needs the sandbox, so a session that makes no such call uses no sandbox. With `immediate`, the default, a worker can start the sandbox as soon as the session is created, so the first tool call waits least.

Since almost every statistics session needs the sandbox, `tool_call` saves little here, and `immediate` is the better fit. A product whose sessions are mostly conversation would benefit from `tool_call` instead.